Updating with actuals and analyzing variance is a follow-up task that Claude can handle for a spreadsheet model after a quarter closes. The user asks Claude to replace the projections with actual results and to break down the variance from the forecast by driver, for example customer count versus ARPU (average revenue per user) versus churn. The breakdown shows where the forecast diverged from reality.